A candle maker's storefront needs two kinds of copy from one bulk job: brief taglines and long scent stories. The developer has been planning two separate jobs, since he expects a single length limit to cover everything he submits together.

Two jobs are unnecessary. In the Message Batches API, as exposed by the Anthropic C# SDK, `Model`, `MaxTokens` and `Messages` are set per request, inside that request's `Params` object. `CustomID`, the request's label, is not part of `Params`. It sits beside it on the entry in `BatchCreateParams.Requests`:

```csharp
var batch = await client.Messages.Batches.Create(new BatchCreateParams
{
    Requests =
    [
        new()
        {
            CustomID = "tagline-cedar",
            Params = new()
            {
                Model = "claude-opus-5-6",
                MaxTokens = 100,
                Messages = [new UserMessageParam { Content = "Write a tagline for a cedar candle." }],
            },
        },
        new()
        {
            CustomID = "story-cedar",
            Params = new()
            {
                Model = "claude-opus-5-6",
                MaxTokens = 1024,
                Messages = [new UserMessageParam { Content = "Write a scent story for a cedar candle." }],
            },
        },
    ],
});
```

Each entry names `claude-opus-5-6` and carries its own limit.